One set of standard account limits, whatever the context length, became the rule on the Claude API on March 13, 2026. A developer no longer had a separate limit to track for requests that used the 1M token context window, on any supported model. What Anthropic removed that day were the dedicated 1M rate limits.